Five YAML frontmatter fields are all the configuration that hookify's example rule about `console.log` statements has. One sets the action to `warn`, one sets the event to `file`, one holds the regular expression to watch for, one turns the rule on, and one supplies its name:

```yaml
action: warn
event: file
pattern: console\.log\(
enabled: true
name: warn-console-log
```

The file itself lists them as `name`, `enabled`, `event`, `pattern`, `action`. Together they define `warn-console-log`, an example rule of the hookify plugin in the GitHub repository anthropics/claude-plugins-official.